The head of operations at a regional utility's web team was comfortable having Claude help investigate alerts, but he wanted to be sure that raising an incident to the highest level stayed with his staff.

Anthropic's claude-tag-oncall plugin draws that line in the checklists of its `incident-investigate` skill. Claude may recommend a severity level, or recommend changing one. Declaring it belongs to a human. Which human depends on the team: it is whoever the oncall memory names for that job. The oncall memory is the shared set of workspace notes where the `oncall-init` setup skill records each team's severity levels, what they mean, who declares an incident, and how often status updates go out. Once his team's section names that person, Claude's role is to recommend, and the named person declares.